**Data settings that rule out two Claude Duet for Mac features**

An organization that has set a custom data retention period, uses customer-managed encryption keys (CMEK), or has zero data retention (ZDR) for Claude Code loses two features in Claude Duet for Mac. The same is true with FERPA or K-12 settings or the HIPAA-ready configuration. One such setting is enough. The first unavailable feature is folders, where Claude searches and reads files in locations added in Settings > This Mac. The second is computer use, the beta capability through which Claude operates allowed apps. This concerns Team organizations and Enterprise organizations in the app's private beta.